**Engagements in the HubSpot CRM API**

HubSpot uses the word *engagement* for a record of activity: a call, an email, a meeting, a note or a task. The endpoint reference in the hubspot plugin of Anthropic's `anthropics/claude-tag-plugins` repository describes all five as CRM objects. They are therefore created, read, updated and archived through the generic v3 object endpoints that also serve contacts, companies and deals. Calls live at `/crm/v3/objects/calls`, notes at `/crm/v3/objects/notes`, and the other types follow the same `/crm/v3/objects/{type}` pattern.

A note is the simplest case, because it has two key properties. The text goes in `hs_note_body`, and the time goes in `hs_timestamp`. The timestamp is not optional: whichever of the five engagement types is being created, the create request must include `hs_timestamp`, written either as an ISO-8601 string or as epoch milliseconds.

```
POST /crm/v3/objects/notes
{
  "properties": {
    "hs_note_body": "Asked for a revised quote.",
    "hs_timestamp": "2025-01-15T10:00:00Z"
  }
}
```

An *association* is the link between two CRM records, such as a note and the contact it concerns. The reference gives two ways to attach an engagement to a contact, company or deal. The first is to include the `associations` array in the create request, which the create body `{properties, associations?}` accepts as an optional field. The second is to create the record first and link it afterward with the v4 associations API. The request above has no `associations` array, so linking that note would take the second route.